**Q: Three delivery modes in MCP Events feels like overkill. Why not standardize on one?**

Any single mechanism would strand at least one kind of deployment, according to SEP-3415 (created 2026-10-05), which defines the Model Context Protocol Events extension for protocol revision `2026-07-28` and later. The deployments that need events are disjoint. A stateless or serverless server cannot hold a connection for each subscriber. A client behind NAT has no public endpoint at which to receive a callback. A client that is sensitive to battery use or cost should not poll. Since no one approach suits all three situations, the extension defines poll, push and webhook delivery.